**PDF document block (Claude API)**

The PDF document block is a content block in a Claude API message that carries a PDF to the model. It is how a developer reproduces in code what Claude.ai offers its users as PDF upload. The block goes in the `content` list of a message, and Claude can then be asked questions about the file. Written as a Python dictionary, with `base64_string` holding the PDF's base64-encoded bytes, the block looks like this:

```python
{"type": "document", "source": {"type": "base64", "media_type": "application/pdf", "data": base64_string}}
```